`session.usage` is the Claude Managed Agents event that carries a session's final cost when the session pauses at its spend cap. On the event stream it comes immediately before the `session.status_idle` event whose `stop_reason.type` is `budget_reached`. A client that handles every event in order and breaks on that idle event has therefore already received the final cost by the time it leaves the loop.